**Q: The Teamtailor plugin for Claude is read-only, right? I assumed it just looks up candidates and I still make every change by hand.**

No, the Teamtailor plugin for Claude can make changes as well as read data. For candidates and applications, it can move applications between pipeline stages, add tags, set custom fields and manage todos. One sample request in the plugin's Claude marketplace listing does two of these at once: "Move Anna to the next stage and tag her as top-candidate". The plugin works through your existing Teamtailor account, and its listing states that it respects your user's permissions.